Roughly 65 seconds on the media WebSocket and roughly 60 seconds on the signaling WebSocket is how long a Zoom RTMS client can go without sending a heartbeat response (`msg_type: 13`) to a Keep Alive Request (`msg_type: 12`). A client that fails to answer has its connection closed, and the expected behavior is to reply immediately. The partner-built Zoom plugin for Claude lists these two numbers as the timeouts of the RTMS heartbeat protocol.